**Our gateway needs its own bearer token, and the Claude API behind it needs our key. How do we send both now that SDK clients hold one credential?**

With the SDKs for API version `2026-10-21`, send the key as an explicit `X-Api-Key` header:

- **C# v13:** keep `AuthToken` and set `X-Api-Key` with `ExtraHeaders`.
- **Go v2:** keep `option.WithAuthToken` and set `X-Api-Key` with `option.WithHeader`.
- **Java v3:** set both headers yourself, as shown here.

```java
AnthropicClient client = AnthropicOkHttpClient.builder()
    .putHeader("Authorization", "Bearer " + gatewayToken)
    .putHeader("X-Api-Key", apiKey)
    .build();
```

Then configure the gateway to strip its `Authorization` header before forwarding the request. The Claude API expects one credential for each request, and after stripping it receives only the key.